**Two procedures with the same name**

Ines, a release engineer, notices that her company-wide check and a project's own check are both called `verify`. She starts drafting a renaming plan, expecting one to overwrite the other.

Claude Managed Agents (beta `managed-agents-2026-04-01`) allows the collision. An organization skill attached to the agent through the Skills API and a repository skill discovered at `.claude/skills/verify/SKILL.md` in a mounted GitHub repository both appear, at different paths. The agent's model, such as `claude-sonnet-5-5`, picks between them based on the request. Two mounted repositories that each ship a skill with the same name are handled similarly: both skills are announced, each with its distinct mount path.

Ines keeps both names and makes each `description` say when that skill applies. Repository skill discovery works only on Anthropic-hosted `anthropic_cloud` environments.